To add, look up or change a user profile from Python, you need three calls in the Anthropic Python SDK, and all of them hand back a `UserProfile` object. Adding a profile sends POST /v1/user_profiles, which the SDK exposes as `client.user_profiles.create`. Looking one up by ID sends GET /v1/user_profiles/{user_profile_id}, exposed as `client.user_profiles.retrieve`. Changing an existing profile uses POST on /v1/user_profiles/{user_profile_id}, and the method for that is `client.user_profiles.update`, which takes the profile ID first and the request parameters after it.

```python
# client: SDK client; params: request parameters
changed = client.user_profiles.update(user_profile_id, **params)  # UserProfile
```